**Troubleshooting: `OutboundWebIdentityFederationDisabledException` during Claude API federation on AWS**

**Symptom.** A workload that uses Workload Identity Federation (WIF) to reach the Claude API calls the AWS STS `GetWebIdentityToken` API, and the call fails with `OutboundWebIdentityFederationDisabledException`.

**Background.** `GetWebIdentityToken` is supposed to return an OIDC token, signed by AWS, that states the caller's IAM identity. The workload then exchanges that token for Claude API access. The call uses whatever ambient AWS credentials the workload has, which is why the same integration serves Lambda, EC2, ECS and EKS.

**Cause.** Outbound web identity federation has not been enabled for the AWS account. The setting is off by default and is account-level, so the fix lies in the account settings and not in the code of one function or task.

**Fix.** Go to **IAM > Account settings** in the AWS console and enable **Outbound web identity federation**, or run this Python call:

```python
import boto3

boto3.client('iam').enable_outbound_web_identity_federation()
```

**Related checks.** The account flag is only one of the requirements. The IAM role used by the Lambda function, EC2 instance or ECS task also needs permission for the operation itself, granted by this policy:

```json
{"Version": "2012-10-17", "Statement": [{"Effect": "Allow", "Action": ["sts:GetWebIdentityToken"], "Resource": "*"}]}
```

Confirm the basic prerequisites as well. The workload must have an IAM role attached and must include the `aws` CLI or an AWS SDK. Whoever finishes the setup on the Anthropic side needs Claude Console permission to create federation issuers, federation rules and service accounts in the organization.